`group.type` replaces `group_type` in the Admin API's rate-limit responses under Claude API version `2026-10-21`. Three places are affected: organization rate-limit entries, workspace rate-limit entries, and the response to setting a workspace's rate limits. None of them returns `group_type` in that version, so callers use `group.type`.